A museum's small IT group wants its morning digest to say in plain English what happened to each security control sign-off, and the developer is inferring it by comparing yesterday's value with today's.

Claude's Compliance API already states it. In the Activity Feed, each `org_security_control_attestation_updated` activity about an attestation on the Security posture page has an `action` field with five listed values. A Python map turns them into digest text:

```python
PHRASES = {
    "attested": "recorded for a control that had none",
    "changed": "saved again with another value",
    "renewed": "saved again with the same value",
    "cleared": "cleared by a person",
    "lapsed": "ended automatically, not by a person",
}
action = activity.get("action")
text = PHRASES.get(action, action)
```

The fallback passes unlisted values through. One exception applies: on or before October 23, 2026 (UTC), a `changed` activity can also record a save with the same value.